Do you need Claude API credentials to start an agent if you already reach Claude through a cloud platform? Not when that platform offers Claude Managed Agents, Anthropic's beta agent harness: its credentials are accepted as the alternative to Claude API credentials. Whichever kind you authenticate with, a beta header goes on every request to a Managed Agents endpoint. The SDK and the `ant` CLI add that header for you. For cloud or self-hosted sandboxes, the organization must also not have HIPAA readiness enabled.